Microsoft Foundry (hosted on Azure) lists exactly one model for fast mode: Claude Opus 5.5, with the status available, through the Messages API. Fast mode is Claude's configuration for up to 2.5x higher output tokens per second. On this platform it has a model ID of its own that ends in `-fast`. Send the request to a deployment of that fast mode model, and do not include the `speed` field that other platforms use.